**Q: Seeing IDs like `srvtoolu_...` in a Claude stream after turning on web search. What are they for?**

That ID links a search call to its results. When Claude's web search tool runs in a streamed Messages API response, the call is a content block of type `server_tool_use`, which is distinct from the `tool_use` type that custom tools produce. Anthropic's Claude Opus 5.6 example opens it like this:

```json
{"type":"content_block_start","index":1,"content_block":{"type":"server_tool_use","id":"srvtoolu_014hJH82Qum7Td6UV8gDXThB","name":"web_search","input":{}}}
```

The next block has type `web_search_tool_result`, and its `tool_use_id` field repeats the same value, `srvtoolu_014hJH82Qum7Td6UV8gDXThB`. The field is named `id` on the call and `tool_use_id` on the result. Match those two values to know which search produced a given set of results.